**Timeline: a product-legal practice profile from setup through the first month**

In Anthropic's claude-for-legal repository, the product-legal plugin's `cold-start-interview` skill builds a practice profile, the configuration file that records how a company's product counsel handles launches. The stages run as follows.

**Gathering seed documents.** Claude reads 10 past launch review docs, taken from the launch tracker or Drive. The skill is specific that these must be review docs and not PRDs (product requirements documents). A PRD describes what a feature does, whereas a review doc shows what concerned the lawyer, and that concern is what Claude needs in order to learn the company's risk calibration: what actually blocked a launch and what shipped.

**Writing the profile.** Claude records the team's practice as it is. If the lawyers freestyle each review, the profile says "reviews are ad hoc, no formal checklist," and Claude does not credit them with a review framework they don't use. The launch-review skill can offer structure at a later point.

**Closing the interview.** With the profile written, Claude delivers a note telling the user that the practice profile learns and gets better as they use the plugins. Ten minutes of setup, the note says, yields a working profile.

**Everyday use.** The note tells users they can always request a change conversationally, with a phrase like "change my escalation threshold to Y" or "update my playbook to prefer X". The relevant skill then writes the change.

**After a month.** By this point, according to the note, the profile reads as if the user had written it themselves.